**Q: Without an election, what keeps MCP leadership succession accountable?**

The checks come from the maintainer structure that already exists. SEP-2085, the Model Context Protocol governance proposal created on 2025-12-05 (status Final, kept as a historical record that omits later changes), designed its succession process to be quick while retaining those checks, and preferred that to an open election. Any remaining Lead Maintainers appoint the successor, by majority vote if there are several, and keep governing in the meantime. When none remain, the Core Maintainers choose a successor by majority vote within 30 days, and until then the project runs by two-thirds vote of the Core Maintainers.